**Q: I came across "Regulatory Legal" in the Claude marketplace. What does it actually do?**

Regulatory Legal is a plugin listed in the Claude marketplace on claude.com, and its listing describes four jobs. It watches regulatory feeds. It diffs new rules against your team's policy library, meaning it compares an incoming rule with the policies you already have. It tracks comment deadlines and open gaps, which are policy items that have been flagged and not yet closed. It also writes a digest for the team, which the listing calls "the digest your team reads Monday morning." The marketplace page has an "Add to Claude" button for the plugin.